A team runs a nightly agent that fixes broken builds across several hundred small web projects. Every job uses one high setting for how hard Claude works, and the team keeps asking which single setting would be cheapest. Each fix is already checked by the project's test suite.

On the Claude Platform, that setting is the effort parameter, which governs how much thinking, tool calling, and self-verification the model does. When a task's outcome can be checked, the cheapest policy is not a fixed effort level at all. The team should run every job at a low level, such as `low`, run the tests, and send only the failing jobs through again at a higher level, such as `high`. Anthropic computed this policy task by task for Claude Opus 5.5 on a SWE-bench Pro subset, where tests check each result.